**Q: Got the classes and prompts pasted from the Claude Cookbook orchestrator-workers recipe. How do I kick off the water bottle demo?**

Create a `FlexibleOrchestrator` with the two prompt templates, one for the planning LLM (orchestrator) and one for the subtask LLMs (workers), then call `process()` with a task and a context dictionary:

```python
orchestrator = FlexibleOrchestrator(
    orchestrator_prompt=ORCHESTRATOR_PROMPT,
    worker_prompt=WORKER_PROMPT,
)
results = orchestrator.process(
    task="Write a product description for a new eco-friendly water bottle",
    context={
        "target_audience": "environmentally conscious millennials",
        "key_features": ["plastic-free", "insulated", "lifetime warranty"],
    },
)
```

You need Python 3.9 or higher, `pip install anthropic`, and your key in the `ANTHROPIC_API_KEY` environment variable. Because no `model` argument is given, the run uses the default, `claude-sonnet-5-5`. The analysis, approaches and copy are printed, and `results` holds the returned dictionary.